**`dispatcher.retentionDays: 0` and what a nonzero value changes**

At its default of `0`, `dispatcher.retentionDays` in `cma-values.yaml` is off. A number of days lets the dispatcher in self-hosted Claude Managed Agents on Kubernetes delete the volume of an unarchived session whose sandbox has been stopped that long. The next sandbox has an empty `/workspace` except for new clones of the session's repositories.

```yaml
dispatcher:
  retentionDays: 7
```

The value should exceed a session's longest wait for a message plus the longest outage. Days already spent stopped count, so deletion can begin within about 5 minutes of applying it. Volumes can be kept longer; archive a session whose files must go.